**What do Claude Tag settings actually control?**

*Q: New admin here. People keep saying "Claude Tag settings" and I don't know what that covers. Also, do I really have to click through every Slack channel in claude.ai to tune Claude for each team?*

A: Claude Tag settings cover two things: whether Claude is on in Slack, and how it behaves there. The behavior side includes its instructions and its model. You don't have to edit channels one by one in claude.ai. The Claude Tag API, a beta for Claude Enterprise organizations only, changes the same settings with requests, so a script can fit Claude to each team, such as giving the support team's channel different instructions from the engineering team's.